**When the client-review skill applies**

The `client-review` skill, part of the meeting-prep-agent plugin in Anthropic's anthropics/financial-services repository, is intended for use before quarterly reviews, annual checkups or ad-hoc client meetings. Its description lists five trigger phrases: "client review", "meeting prep for [client]", "quarterly review", "prep for [client name]" and "client meeting". In two of these, the bracketed text is a placeholder for the particular client.